**For a skill-bundle plugin in Claude Code, my understanding is that `skills` paths can be nested and don't have to be direct children. Am I right?**

You are. A skill-bundle plugin is one whose marketplace entry declares its skills directly with `"strict": false` and a `skills` array, because the source repository has no `.claude-plugin/plugin.json`. Each path in that array is relative to `source.path` and points at a directory containing a `SKILL.md`. Paths can reach deeper than a single level. The anthropics/claude-plugins-official README gives this example:

```json
["./libA/skill-1", "./libB/skill-2"]
```

That array exposes a curated subset of skills across multiple library subdirectories, here `skill-1` from `libA` and `skill-2` from `libB`.